A QA engineer is asked to cover a colleague's new style check for the Anthropic SDK for Java with a test. She notices the check is marked as needing type information and wonders where the test belongs and whether it is written differently.

In the anthropics/anthropic-sdk-java repository, tests for the custom detekt rules in the `anthropic-java-detekt-rules` module go in `AnthropicRulesTest.kt`. The marking matters: when a rule is annotated with `@RequiresTypeResolution`, its test uses `compileAndLintWithContext(env, ...)`. Her colleague's rule carries that annotation, so that is the call she uses. Writing the test is the last of the five steps for adding a rule. She can then run the module's unit tests:

```bash
./gradlew :anthropic-java-detekt-rules:test
```

To finish adding the rule, the contributor runs `./scripts/detekt-baseline` and commits the updated baselines.